**Filling in a component sheet for a Claude Enterprise MCP tunnel**

A sheet that tracks what Anthropic publishes for a Claude Enterprise MCP tunnel needs three rows and two value columns. The columns hold a version and a `sha256` digest, because each release gives both for every component. One row is for the Helm chart, one for the proxy image and one for the tunnel client image. In the name column, the chart goes by `tunnel`, the proxy image by `tunnel-gateway` and the client image by `tunnel-client`.